# How to Lay Out a SKILL.md on the ShopCo Pattern

These steps follow the example that accompanies the `data-context-extractor` skill in the `data` plugin of Anthropic's anthropics/knowledge-work-plugins repository. The example describes ShopCo, a fictional e-commerce company using Snowflake.

**Step 1: Write the frontmatter.** It has two fields, `name` and `description`. The description identifies the company and warehouse, states what context the skill supplies, and lists numbered "Use when" triggers:

```markdown
---
name: shopco-data-analyst
description: "ShopCo data analysis skill for Snowflake. Provides context for querying e-commerce data including customer, order, and product analytics. Use when analyzing ShopCo data for: (1) Revenue and order metrics, (2) Customer behavior and retention, (3) Product performance, or any data questions requiring ShopCo-specific context."
---
```

**Step 2: Set the headings.** The example runs from SQL Dialect to Entity Disambiguation, then Business Terminology, Standard Filters, Key Metrics, Knowledge Base Navigation and finally Common Query Patterns.

**Step 3: Record the dialect rules first.** For Snowflake, the example writes table references as database.schema.table, wraps case-sensitive names in double quotes such as `"Column_Name"`, and removes a column with `SELECT * EXCLUDE (column_to_exclude)`.

**Step 4: Disambiguate entities.** Entity disambiguation means spelling out the different things that one business word can denote. At ShopCo, "customer" might be a login user, a purchasing customer or a billing account. The example ties each meaning to a table and ID column, such as `CORE.DIM_ACCOUNTS` and `account_id` for the billing account. It then gives each relationship with its join key: User to Customer is 1:1, with `customer_id` equal to `user_id` for purchasers, and Account to User is 1:many on `account_id`.